A tunnel that never comes up points to the first of three layers where requests through MCP tunnels on Claude Platform can fail: the outbound connection to the tunnel edge. Inner TLS and upstream routing are diagnosed afterward. The usual suspects at this first layer are a problem with the `TUNNEL_TOKEN` credential or firewall rules stopping traffic from leaving for the edge. Before investigating anything else, read the logs of cloudflared, the stack's outbound connector. MCP tunnels are in research preview.